**`webinarPollUpdate`, `webinarSurveyUpdate` and related operations**

`webinarPollUpdate` updates a webinar poll with PUT, whereas `webinarSurveyUpdate` updates a webinar survey with PATCH. In the Zoom Meetings API, polls form a collection that `webinarPolls` lists and `webinarPollCreate` adds to, with each poll addressed by `pollId`; the survey path takes no extra ID. The Zoom plugin in Anthropic's knowledge-work-plugins repository lists these endpoints.

```
GET    /webinars/{webinarId}/polls           webinarPolls
POST   /webinars/{webinarId}/polls           webinarPollCreate
GET    /webinars/{webinarId}/polls/{pollId}  webinarPollGet
PUT    /webinars/{webinarId}/polls/{pollId}  webinarPollUpdate
DELETE /webinars/{webinarId}/polls/{pollId}  webinarPollDelete
GET    /webinars/{webinarId}/survey          webinarSurveyGet
PATCH  /webinars/{webinarId}/survey          webinarSurveyUpdate
DELETE /webinars/{webinarId}/survey          webinarSurveyDelete
```